**`--location` when creating a key ring for Claude CMEK**

`--location` in `gcloud kms keyrings create` accepts any Cloud KMS location when the key ring will hold a key for Claude's customer-managed encryption keys (CMEK). No region is mandatory, although `us-east5` and `us-central1` deliver the lowest latency. The command can be skipped when an existing key ring is reused.

```bash
gcloud kms keyrings create <your-keyring-name> \
  --project=<your-project-id> \
  --location=<region>
```